An administrator at a translation agency inherited a Claude Desktop configuration with several similar lines, all meant to stop Claude from looking into a person's other conversations. She wanted to shorten the list without changing the result.

For third-party (3P) deployments, Claude Desktop v20.3155.1 (2026-12-24) changed `disabledBuiltinTools`, the list of built-in tools that are turned off, so that one entry does the job:

```
mcp__session_info__conversation_search
```

It keeps Claude from searching, listing, and reading a person's other chats and tasks. One exception remains: a project's main chat can still read its threads. The cleanup has an order. She had to update all devices before she removed the other `mcp__session_info` entries, so she left those lines in place until the last laptop had the new version.